**Briefing: the customers and partners behind Enterprise Frontier Safeguards**

**Subject.** Enterprise Frontier Safeguards (EFS) is Anthropic's way of monitoring for misuse while enterprises hold their own data. Anthropic announced it in September and has since opened it in public beta.

**Who took part.** More than 100 customers worked with Anthropic on further development after the announcement. A quarter of the Fortune 100 were among them, as were many companies from healthcare, financial services, law and other industries with strict rules on data visibility. Enterprises that evaluated EFS in private beta included Bridgewater, Salesforce and Stripe.

**What customers said.** Stripe stated that EFS "will enable us to use frontier models with added protection against misuse" and "will also let us retain conversation logs in Stripe's AWS environment, with access and review governed by Stripe's security controls." A statement from Cisco called the balance of "keeping enterprises in control of their data without abandoning frontier-model safety" critical to broader adoption of advanced AI in security-sensitive organizations like Cisco.

**The related guarantee.** EFS promises no operator human review. Employees of Anthropic and of the cloud provider do not access a customer's inputs and outputs. That access belongs only to automated safety monitoring, the layer that checks many requests for patterns of misuse.

**Route to adoption.** Anthropic said that it would notify eligible customers with instructions for starting. Setup is covered in the developer docs and the architecture in a security whitepaper. Consulting partners such as Accenture, Deloitte, KPMG and PwC offer another way to deploy EFS.